**The behavior exists, but search can't find it**

Email validation clearly happens somewhere in the project, yet no filename suggests it and a plain text search doesn't reveal the right place. A question like "where do we validate email addresses in this codebase?" solves this when put to Claude Code, the coding agent from Anthropic. After searching the repository and opening likely files, the agent answers with paths, line numbers and nearby context. If the logic appears in more than one place, the answer also identifies the source of truth among them.